**Does the real MCP design work happen in maintainer-only Discord channels that the rest of us can't see?**

That is not what private channels are for. Channels on the Model Context Protocol (MCP) Contributor Discord are public by default. Some maintainer decision channels are read-only.

Private channels do exist, restricted to designated maintainers and Community Moderators, and they are allowed for only three purposes:

- security incidents, meaning CVEs and protocol vulnerabilities
- people matters and Code of Conduct matters
- coordination that needs an immediate or focused response from a limited audience

Routine development is outside that list. Technical and governance decisions also get written up on GitHub, in a Discussion with the `notes` label or on the pull request of the Specification Enhancement Proposal (SEP) concerned.